`countTokens(...)`, reached through `client.messages()` in the Claude Java SDK, reports how many input tokens a request contains. Its argument is a `MessageCountTokensParams` that names the model and holds the messages. The number itself is read from the returned object with `.inputTokens()`, which gives a `long`.

```java
import com.anthropic.models.messages.MessageCountTokensParams;

long tokens = client.messages().countTokens(
    MessageCountTokensParams.builder()
        .model("claude-opus-5-6")
        .addUserMessage("Hello")
        .build()
).inputTokens();
```

This example counts the message "Hello" for `claude-opus-5-6`, the model ID of Claude Opus 5.6.